**I've got the `match` part of my SPIFFE federation rule figured out. What are the remaining fields, and does the lifetime one set SPIRE's token TTL?**

An example Anthropic federation rule for a SPIFFE workload sets these alongside `match`:

```json
"name": "spire-inference-worker",
"issuer_id": "fdis_...",
"target": {
  "type": "service_account",
  "service_account_id": "svac_..."
},
"workspace_id": "wrkspc_...",
"oauth_scope": "workspace:developer",
"token_lifetime_seconds": 600
```

They cover the rule's name, its federation issuer, the service account that it targets, the workspace, the OAuth scope and a lifetime.

That lifetime has no effect on the JWT-SVID, the identity token that SPIRE issues. `token_lifetime_seconds` applies to the Anthropic access token that the exchange returns, 600 seconds here, and the Anthropic SDK refreshes that access token automatically.